The advisor tool is in beta, and its list of accepted advisors is shorter on Claude Sonnet 5.6. A request to Claude Sonnet 5.6 that names Claude Sonnet 5.5 as the advisor returns a 400 error. Anyone using that advisor should switch to a supported one. Claude Sonnet 5.6 itself qualifies, so the same model can handle the request and serve as the advisor.